**Questions and answers: when updating Claude Desktop is the fix**

*I upgraded the `claude` command in my terminal. Why did the Code tab not change?*

For local sessions, the Code tab in Claude Desktop runs a Claude Code copy of its own, downloaded and updated by the desktop app. Its version can differ from the terminal's, and neither update affects the other copy. Update Claude Desktop and begin a new session to get the newer Claude Code there.

*The app opens to a blank, unresponsive screen. Can an update help?*

It is the second step, after restarting the app. Check for updates and restart when the update is ready. The route depends on the platform:

- macOS: **Claude > Check for Updates…** in the menu bar.
- Windows: press **Alt**, then select **Help > Check for Updates…**. A Microsoft Store install updates through the Store.
- Linux: apt.

*We use a third-party provider, and new sessions show the environment above the prompt box. Which version puts it underneath?*

The environment is the setting for where Claude runs, and seeing it above the box marks the earlier Code tab layout. If your sessions run on your computer, update Desktop to v3.1623.0 or later. If they run on your organization's infrastructure, you need v4.29.0 or later, and it comes from your administrator. The administrator is also the person to ask when you aren't sure where your sessions run.